**Found a workaround, I think! Anthropic's Verification Portal says "You have view-only access here" in our main organization, but I could hop into a different organization to get the Link account button, link our cloud account there, and move it over later. Any downside?**

There's a real one: you can't move the link afterward, so don't switch organizations just to get the button.

With view-only access, the page has no **Link account** button for you. The person who can link the account is an admin of all the organizations that are linked to yours in the portal, so ask one of them to do it. You can also contact Anthropic support.